# Code Review: A Generated-File Download Script for the Compliance API

A teammate submitted this shell function for fetching files that the assistant created via tool use in Claude chats, using the Claude API's Compliance API:

```bash
download_generated_file() {
  local id="$1"
  if [[ "$id" != claude_gen_file_* ]]; then
    echo "bad id" >&2
    return 1
  fi
  curl "https://api.anthropic.com/v1/compliance/apps/chats/generated-files/$id/content" \
    -H 'anthropic-version: 2026-10-21' \
    -H "Authorization: Bearer $ANTHROPIC_COMPLIANCE_API_KEY"
}
```

**The prefix check should be removed.** The endpoint's one path parameter, `claude_gen_file_id`, is a string, and `claude_gen_file_abc123` is offered only as an example of one. Callers are told to treat the id as opaque, so the script should not make its behavior depend on the id's internal shape. Any id that appears in `chat_messages[].generated_files[].id` of the chat messages response is accepted by the download endpoint, and a local pattern test can only get in the way of that.

**The headers are fine as written.** They match the endpoint's reference example, which authenticates through `Authorization: Bearer $ANTHROPIC_COMPLIANCE_API_KEY` and sets `anthropic-version` to `2026-10-21`. One reviewer asked whether `x-api-key` was missing. The endpoint lists two headers, `anthropic-version` as a string and `x-api-key` as an optional string, so leaving out `x-api-key` here is consistent with both the header list and the example.

The revised function passes the id straight through:

```bash
download_generated_file() {
  curl "https://api.anthropic.com/v1/compliance/apps/chats/generated-files/$1/content" \
    -H 'anthropic-version: 2026-10-21' \
    -H "Authorization: Bearer $ANTHROPIC_COMPLIANCE_API_KEY"
}
```